**Q: Since I can't switch thinking off on Claude Sonnet 5.6, I assume Anthropic doesn't charge for it and there's nothing I need to tune?**

That assumption is mistaken. On Claude Sonnet 5.6, thinking (the reasoning Claude does before answering) is always on, and it is billed as output tokens. You do have a way to influence how many tokens you use: in its December 21, 2026 changelog entry, Anthropic advises developers who want to use fewer to choose a lower effort level with the `output_config.effort` parameter. Setting `thinking.type` to `between_tools` to skip up-front thinking won't work as a way to save tokens on Sonnet 5.6, because those requests return a 400 error. Use `adaptive` there and lower the effort level instead.